**When the Zoom SDK destroys a container by itself**

An app's own teardown calls are not the only way Custom UI objects disappear in the Zoom Meeting SDK for Windows. The SDK can also destroy containers without being asked, and the end of a meeting is one such case. The app then needs to set its stored pointers to null. As the partner-built Zoom plugin in the anthropics/knowledge-work-plugins repository points out, two callbacks serve this purpose: `onVideoContainerDestroyed` for the video container and `onShareRenderDestroyed` for the share render, the window that shows screen shares. Both belong to the `ICustomizedUIMgrEvent` interface.